The OneSignal MCP server gives AI agents tools for segments, templates, messages and apps in OneSignal's customer engagement platform. MCP is the Model Context Protocol, and the server is listed in the Claude marketplace. Its tools in these areas include:

- `create_segment`
- `get_segment`
- `list_segments`
- `create_template`
- `get_template`
- `list_messages`
- `list_apps`
- `get_app_channel_availability`